Supplying a JSON schema to the Claude API through structured outputs does not make every response conform. When Claude declines a request on safety grounds, what comes back may depart from the schema, and the response carries `stop_reason: "refusal"`. JSON may also be unfinished because the token allowance ran out, which calls for a higher `max_tokens` value; that situation is labelled `stop_reason: "max_tokens"`.